**Automation mode in the Claude Code GitHub Action**

Automation mode is how the Claude Code GitHub Action runs when the workflow includes a `prompt` input. Claude carries out that prompt with no need for anyone to mention `@claude`. The checks on who can trigger runs (write access and human actor) still apply, so a rejected actor makes the run fail. Posting to the issue or pull request has two conditions in this mode: the prompt has to direct Claude to post, and Claude has to have a tool that can do the posting.